**Q: Who decides when Claude reviews our pull requests, and how deep it goes? I assumed each PR author picked that.**

Those controls belong to an Owner or a Claude Ship admin. Code Review, the managed service in which Claude reviews GitHub pull requests for your Claude organization, has two things they control: when reviews run and how thorough the reviews are. Both are set for each repository.

If you want the timing or the thoroughness changed in your repository, an Owner or Claude Ship admin is the person to ask. As an author, you can still ask for a new review of your own pull request by posting `@claude review` as a top-level comment.